A documentary filmmaker's trailer has vanished from a hosting site after a copyright complaint that she believes named the wrong footage. She and her lawyer want it restored.

Counter mode of the takedown skill in Anthropic's ip-legal plugin (repository anthropics/claude-for-legal) drafts the response:

```
/ip-legal:takedown --counter
```

Before drafting, the skill confirms the predicate, meaning four conditions. The content was taken down in response to a DMCA §512 notice. There is a good-faith belief of mistake or misidentification. The user is ready for the federal-jurisdiction admission. An attorney is in the loop.

The skill then drafts the §512(g)(3) counter-notice and runs a loud gate, a checkpoint covering the federal-jurisdiction admission and the perjury statement, before writing output. The gate exists because a counter-notice is a sworn statement that consents to federal jurisdiction and can become litigation.